Permission modes in Claude Code let you choose how hands-on to be. Claude Code can ask you before it runs commands or makes changes. Alternatively, it can run in auto mode, where a background safety check screens most actions instead of prompting you. That check covers most actions, not all of them. Under either approach, you control the permissions of Anthropic's agentic coding tool.